A researcher sharing a workflow with an AI can lead it, keep one step, review the output, run the whole system or calibrate it. Which to pick turns on the kind of work and the point where human judgment counts most, so no option ranks above the others, and accountability for the work never leaves the researcher. AI Fluency for Scientists (beta) on Claude Academy labels these five roles, in that order, you at the front, in the middle, at the back, running the system and calibrating the system.